An admin creating a survey on a Claude Enterprise plan, where the feature is in beta, doesn't start from a blank form. Three free-text prompts are already there: the user's most valuable recent work with Claude and how they knew the result was better, a setup, habit, or way of prompting that a teammate should copy, and what would break or slow down first without Claude. A multi-select prompt covers how Claude changed the time the described work took. These are the four default survey questions, and questions can be added or removed before the survey goes live.